**Q: A colleague told me Fibery is basically a roadmap tool for software startups and nothing more. Is that accurate?**

That description is too narrow, going by Fibery's own listing in the Claude marketplace. The listing names four kinds of organizations that use the modular work platform: startups, agencies, enterprises and non-profits. Product roadmaps are one of the uses it mentions, alongside customer feedback, sales CRM, hiring, OKRs and client projects. So by Fibery's account, the platform covers sales, recruiting, goal tracking and client work as well as product planning, and startups are only one of the groups using it.